**If I ask Claude something like "does the new screen look right?" about my iOS app, when does the simulator start? And what should I do after a bug fix?**

In Claude Code Desktop on macOS, a request that's about seeing the app, like the one you quoted, leads Claude to start a simulator before it begins the work. The app then shows up in the iOS Simulator pane, the public beta view that streams the simulated device next to your conversation. For the second part, make verification an explicit request: after Claude fixes a bug or changes a screen, ask it to verify the change.